A developer who rotates off one project needs a narrower offboarding step than one who leaves the company. The Claude Admin API's Python SDK covers the first case with `client.organization.workspaces.members.remove`, whose result carries `user_id`, and the second with `client.organization.users.remove("user_...")`, whose result carries `id`. Claude Console organizations run both with `ANTHROPIC_API_KEY` unset and an access token exported as `ANTHROPIC_AUTH_TOKEN`. The example shows the single-workspace removal.

```python
client = anthropic.Anthropic()

removed_member = client.organization.workspaces.members.remove(
    "user_01WxYzAbCdEfGhJkMnPqRsTu", workspace_id="wrkspc_01JwQvzr7rXLA5AGx3HKfFUJ"
)

print(f"user_id: {removed_member.user_id}")
```